**An agent that reads `/mnt/memory/` and a planned move to your own hosts**

Whether an agent still has content under `/mnt/memory/` after you start running its sandbox yourself depends on the platform you use for Claude Managed Agents (beta). On Claude Models on Google Cloud (Anthropic managed) or Claude Platform on AWS, the feature is reserved for sessions in a cloud environment, and a self-hosted sandbox session can't use it. Apart from those two platforms, it survives the switch. The feature behind that path is memory stores.